The `ui-toolkit/web` skill in the partner-built Zoom plugin includes a list of must-remember rules for the Zoom Video SDK UI Toolkit, and two of them concern credentials. The JWT, the token passed to the toolkit in the `videoSDKJWT` config field, should always be generated server-side. The SDK secret should never be exposed client-side.